**Can my audit job just auto-disable every key without an expiry?**

*I figured a deactivated Claude API key gets some grace period, so a nightly cleanup should be low risk.*

A deactivated key starts failing requests immediately. A "no expiry" rule also flags keys that serve production traffic, so an unattended Admin API cleanup could take down a live service. Do a dry run first and have someone read the flagged list. A switch in your Python script handles this:

```python
APPLY = False
for key in flagged:
    if APPLY:
        key = client.beta.organization.api_keys.update(key.id, status="inactive")
    print(key.name, key.status, "" if APPLY else "(dry run, unchanged)")
```

`flagged` holds the keys your audit picked out of `client.beta.organization.api_keys.list()`. Set `APPLY = True` only after the review. A mistake can be undone with `status="active"`, but requests fail in the meantime.